SEP-1302 (created 2025-08-05) suggested which Steering groups of the Model Context Protocol (MCP) should become Working Groups, the type of group that produces deliverables such as SEPs or implementations. The list covered all official SDK groups, Registry, Documentation, Inspector and Server Identity. Agents was also included, for Long Running / Async Tool Calls, with an open question about adding an Agents Interest Group on top. Governance was to become a Working Group too, or be retired if no more work remained.